"Agentic Trust Management on demand." is the tagline of one plugin in the Claude marketplace, and that plugin is Drata. Someone who wants to work with the Drata platform from Claude can find the entry at claude.com/marketplace/plugins/drata and add it from there using the "Add to Claude" link, which opens in a new tab.